Some of a wedding-planning app's vendor-research sessions hold weeks of collected quotes, while others were throwaway tests. The agent behind them runs on Claude Managed Agents, was flagged by risk detection, and now has fewer tools. Because existing sessions keep the tools they started with, the administrator has to deal with every one of them.

The order is:

1. Interrupt any sessions that are running.
2. For each of the agent's sessions, either update its tools or archive it.

The choice is made session by session. An archive can't be reversed, and an archived session can lose its files. For that reason the administrator updates the tools on the sessions with quotes and archives only the tests that nobody needs.